**Rate limits for programmatic tool calling (Claude API)**

Programmatic tool calling allows Claude to write a script that invokes tools within a code execution container, and it requires tool version `code_execution_20260120` or later. Calls made this way fall under the same rate limits as regular tool calls. They are also counted one by one: every tool call that code execution issues counts toward the limits individually. A script that looks up 20 records with 20 tool calls therefore counts as 20 calls, even though it is a single code execution.